**I want help with retirement planning, but I honestly don't know what kind of analysis to ask for. Do I need to figure that out first?**

You don't. Tell Claude Opus 5.5 your situation and what you want to understand, and it works out the analytical approach from that context by itself.

A good prompt states your age, the age you hope to retire, your account types and how much they hold, your incomes, monthly spending and when the mortgage is paid off. It then closes with an open question, such as: "Where does this plan break and what are the highest-leverage moves?" Your uploaded financial documents supply the detail. Check any resulting strategy with a qualified financial professional before you act.